Get effective organization settings is the endpoint to call for the present value of a Claude organization setting. The Claude Compliance API Activity Feed cannot stand in for it. Activities such as `claude_organization_settings_updated` are written when someone saves a change to a setting, and a new default introduced by Anthropic produces no activity at all.